**Q: Fewer input tokens always means faster. So why did my Claude agent get slower after I added tool search and a document lookup tool?**

The premise holds only per call and for the first token. Input-reduction techniques on the Claude API, which include trimming the prompt, deferring content with tool search or skills, and tools that return only the needed data, can each add a call or add tokens somewhere else. The model may also spend turns fetching what it previously read inline. Extra calls and turns of that kind are the first thing to look for in your agent's runs.

Whether the saving outweighs the overhead depends on your workload, so let an eval of representative tasks decide which techniques to keep. You may end up keeping one of your two changes and reverting the other.